The animate skill belongs to CoDesign, a design plugin for AI agents in the Claude marketplace. It is meant for cases where an existing CoDesign design should move. Its description gives sample requests that call for it: "animate this", "make it move", "turn this post/poster/carousel into a video", "motion version" and "make a loop of this".